**Auditing the life of an Inference hooks configuration**

An organization's Inference hooks settings, such as the endpoint that receives prompts and responses for inspection, can be created, changed and removed. The Claude Compliance API feed logs creation and later edits under the same type, `inference_hooks_config_updated`, and logs removal as `inference_hooks_config_deleted`. A request for both types returns these configuration changes together:

```
GET /v1/compliance/activities?activity_types[]=inference_hooks_config_updated&activity_types[]=inference_hooks_config_deleted
```